**Developer reports `431`, gateway logs are empty. Did the request even arrive?**

Empty logs don't show that the request missed the gateway. The Claude apps gateway writes no log line and no audit event for a request that it rejects with `431` because the headers are too large, so searching either record turns up nothing. Work from the symptom instead: the gateway returns `431` when headers total more than 256 KiB, more than `limits.max_request_header_bytes` if you set it, or more than 16 KiB on versions before v2.1.284. A signed-in developer who belongs to many groups in your identity provider can run into this error.